**Checking content against policy before release**

User comments, seller listings, ad creatives and marketing campaigns arrive faster than a review team can read them, and each item must be published, rejected or routed to a human reviewer. The standard they are held to is plain-English text from a policy, legal or brand team, while the enforcement side needs consistency, low cost and auditability. This pre-release check against a written policy is what the Claude Cookbook guide "Content policy enforcement with Claude" calls content moderation.